**Startup events that precede `system/init`**

`plugin_install`, `hook_started`, `hook_progress`, and `hook_response` are the startup events that can appear ahead of `system/init`, the session metadata event, in the `stream-json` output of a non-interactive Claude Code run (`claude -p`). The `plugin_install` events show up when `CLAUDE_CODE_SYNC_PLUGIN_INSTALL` is set. The three hook events show up while a configured `SessionStart` or `Setup` hook is running, and Claude Code streams them as the hook produces them.